# Questions from host developers about subagents and MCP list caching

These answers summarize SEP-2567 (created 2026-03-11, status Final), the Model Context Protocol (MCP) proposal that removes sessions. The current MCP specification has the authoritative requirements.

**Why did hosts with subagents call `tools/list` so often?**
Any server might scope its tool list to the session, and a host could not identify those servers ahead of time. That possibility forced a call from every subagent to every server, every time: `O(subagents × servers)`. With many short-lived subagents, the listing overhead could outgrow the protocol traffic of the tool calls themselves.

**Why did SDKs and gateways not simply cache per server?**
The specification gave no assurance that a list stayed valid across sessions. In February 2026 the MCP Python SDK's design issue for client-side list caching still listed the cache key, per-session or per-server-URL, as an open question. An April 2026 agentgateway issue is cited for gateway implementers who shipped per-session caching for lack of that assurance.

**What does the call count become without sessions?**
It drops to `O(servers)`. The orchestrator, the agent that spawns the subagents, fetches each list a single time. Subagents inherit those cached lists at zero cost.

**What may a list still depend on?**
Caching works when the result is determined only by the server deployment and the authenticated principal.

**How does a client learn that a cached list is stale?**
SEP-2549 specifies the explicit invalidation signal: a server-advertised TTL (time to live) together with `notifications/*/list_changed`.

**Is SEP-2549 enough by itself?**
No. Its caching model holds only when lists do not also differ from one session to another. The removal of sessions in SEP-2567 is what makes that model safe.